An independent financial planner spends much of her research day working in Claude, and she keeps leaving the conversation to look up Vanguard's ready-made portfolios elsewhere. She wonders whether that information can come to her inside Claude.

It can, through Vanguard Advisor Tools, a connector listed in the Claude marketplace. A connector is an add-on that links Claude to an outside source of data, and this one brings Vanguard's model portfolio data and content into Claude. Its listing carries the tagline "Access Vanguard models data and content from Claude."

To set it up, she opens the listing at https://claude.com/marketplace/plugins/vanguard-advisor-tools and selects "Add to Claude," which opens in a new tab. The connector is read-only, and it exposes only publicly available US model data.